**Q: Where does the Chat SDK × Claude Managed Agents quickstart decide who is allowed in? I've built Slack bots before, and there the platform vouched for each request.**

Identity comes from the `getUser` function in `src/bot.ts`, which the quickstart's `skill.md` calls the security boundary. Slack and WhatsApp sign every webhook, but a browser request proves nothing, so the app needs its own check on every route that exposes a conversation. The Chat SDK web adapter calls `getUser` on each `/api/chat` POST. `src/app.ts` runs the same check, through `authenticate`, before `/api/activity`, `/api/sessions` and `/api/history`. If `getUser` returns `null`, the result is a 401 on all of these routes.